While adding a payments settings page to a customer-survey analyzer, a developer copied the Claude login control from the home page and changed only its words. Testers now report that clicking it sends them through login instead of asking them to approve anything. The link target is the cause. In Claude Platform OAuth (beta), the Linked billing button's `href` points to the route on your own back end that starts the approval. Anthropic's sample puts that route at `/claude/billing/link`, while the copied `/auth/claude` is the sample route that starts the sign-in.

Corrected markup, with the logo SVG abbreviated:

```html
<a class="claude-button" href="/claude/billing/link">
  <svg ...>...</svg>
  Link your Claude organization
</a>
```

The path is on the survey tool's own server, so the developer has to implement the approval-starting route and keep the `href` matched to wherever it lives.